For creating a case and the items attached to it, Claude has six tools whose names begin with `create_case`. The case itself uses `create_case`, while documents, notes, stages, status updates and subfolders use `create_case_document`, `create_case_note`, `create_case_stage`, `create_case_status_update` and `create_case_subfolder`. These tools come from the 8am MyCase plugin, which connects Claude to 8am's legal practice management software, MyCase, where adding records through Claude is an Advanced-plan capability.